**Q: I'm writing our internal guideline on which Claude model engineers should reach for first, and when they may step up. What order makes sense?**

Make Claude Opus 5.6 the starting point for most workloads. Its effort parameter defaults to `medium` on the Claude API, so a disappointing eval result at that level is a reason to raise effort and test again before changing models.

Allow a move to Claude Fable 5.2 in two cases. The first is that evals on Claude Opus 5.6 at higher effort still fall short. The second is that the work itself calls for demanding reasoning or long-horizon agentic tasks.

Include one caveat: an organization that uses zero data retention should check the data retention requirements before choosing either Claude Opus 5.6 or Claude Fable 5.2.